**Events that revoke a `billing:attribution` connection's tokens**

A `billing:attribution` connection in Claude Platform OAuth (beta) lets an app bill a customer's Claude organization, and several events revoke its tokens, the current access token included. Among them are an unlink by either the customer or the app, the archiving of the workspace the tokens run in, and the app revoking one of the connection's tokens at the revocation endpoint. Replacement does it too: the customer approves a new authorization request with different scopes for the same user profile, and the app exchanges its code.